**Leaving room in the turn limit**

Luis caps his Python report-writing agent at a tight number of turns, based on runs that kept the full history. Now he wants long conversations summarized automatically and wonders whether the cap still fits.

The feature he needs is compaction on the Claude API: the `compact_20260112` context edit, enabled by the beta flag `compact-2026-01-12`, which replaces older turns with a summary at a token trigger. A smaller context doesn't necessarily mean a shorter run. In the Claude Cookbook demo (March 20, 2026), the baseline without context management completed in 5 turns, while the compacted run took 7. After the summary replaced the history at turn 4, the agent made two additional calls to `search_files`, one of the demo's own tools, before its final answer.

That run had a 12-turn allowance and peaked at 169,164 tokens against the baseline's 335,279. Luis loosens his cap and measures his own task.